**I just opened my Etsy shop and have no idea how early people get ready for holidays. Can the Seasonal Planner for Etsy plugin tell me what's coming up and when to begin?**

It can, through its `seasonal-calendar` skill. This skill, part of the Seasonal Planner for Etsy plugin in the Claude marketplace, shows which holidays and seasons an Etsy seller should prepare for now and which come next. It supplies three kinds of dates: when to start, the holiday itself, and the clean-up week. The skill is meant to be used when a seller asks what season to prepare for or when to list, so a question like yours is the kind it answers. The plugin covers Christmas, Valentine's Day, Mother's Day, Halloween and other US holidays.